**`vpcId` in the demo's CDK deploy**

`vpcId` is the value that tells the CDK deploy of Anthropic's archived Long-Horizon Coding Agent Demo which VPC (virtual private cloud) to use. Deploying without it creates a new VPC, which matters because the AWS account has a VPC limit. The onboarding guide gives two options. One is to always pass the flag:

```bash
-c vpcId=<YOUR_VPC_ID>
```

The other is to set `VPC_ID` in `Makefile.local` and run `make deploy-infra`, which passes it automatically.